**Questions and answers: local session messages in the Claude Compliance API**

*What does a `MessageListResponse` object represent?*

It stands for one turn in the transcript of a local session. That turn comes from either the user or the assistant, and the same object type covers both. A user's message and the assistant's reply to it are two separate turns, so each corresponds to its own `MessageListResponse`.

*Which endpoint reads a local session's transcript?*

The endpoint is called "Retrieve local session messages". It is a GET request to `/v1/compliance/apps/sessions/local/{local_session_id}/messages`, where `{local_session_id}` is replaced with the identifier of the local session.

*How many sessions does one request cover?*

A request reads the transcript of one local session, the one named in the path. Reading the transcripts of two local sessions with this endpoint means calling it for each `local_session_id`.

*In what order do the messages arrive?*

By default, the endpoint returns them oldest-first. The earliest turns lead and the most recent turns come last, which matches the chronological order of the session.

*Where is this endpoint documented?*

Anthropic's API reference covers it on the page titled "Messages" at https://platform.claude.com/docs/en/api/compliance/apps/sessions/local/messages. That page summarizes the operation in one sentence: "Read one local session's transcript, oldest-first by default."